A correctly defined MCP server can provide no tools because it hasn't been approved. In an interactive Claude Code terminal session, servers scoped to the project through `.mcp.json` may need your approval once. A pending approval status in `/mcp` is cleared by restarting and accepting the prompt. Having declined that prompt earlier adds one step before the restart and approval, which is running `claude mcp reset-project-choices`.